**Auto mode in SDK apps and the GitHub Action: `$` and `~`**

Auto mode in SDK apps and the Claude Code GitHub Action was tightened in Claude Code 2.1.359, released January 5, 2027. Bash commands containing syntax such as `$` or `~` became subject to a check and could be refused, even when an allow rule matched them. One exception remained: an exact rule that covers the whole command still skips the check.